Three engineers at a retailer now share responsibility for the Claude apps gateway, but Terraform's record of the deployment sits on Omar's laptop.

For teams, the README of the gateway's AWS Terraform module (`examples/gateway/aws/terraform` in anthropics/claude-code) recommends remote state, so that state is shared, locked and out of git. State holds secrets and must never be committed. Omar adds a `backend.tf` with an S3 backend:

```hcl
# backend.tf
terraform {
  backend "s3" {
    bucket       = "<your-tf-state-bucket>"
    key          = "claude-gateway/ecs"
    region       = "us-east-1"
    use_lockfile = true # S3-native locking (Terraform >= 1.10); or set dynamodb_table
  }
}
```

He replaces the bucket placeholder with the team's own. The `use_lockfile = true` line turns on S3-native locking, which requires Terraform 1.10 or later. The alternative for locking is to set `dynamodb_table`.